**We've always compacted with `summarize(messages[:-k])` plus `messages[-k:]`. The recent turns are verbatim, so shouldn't their thinking still verify on the Claude API?**

Verbatim recent turns aren't enough, because the preserved-thinking prefix check covers the history before each `thinking` block. Keep-tail compaction and keep-first truncation remove a run of older turns while the first message and newest turns stay intact. That break is `tail_kept`, kind `blocks_removed`.

The retained turns' thinking verifies only behind an on-demand compaction block, which requires the `compact-2026-09-04` beta. Without it, send `drop_block` (the `prefix_mismatch_behavior` mode that drops failing blocks) from the compaction onward, or strip that thinking yourself. Never do so in the middle of a tool round. Measure the effect, decide, and record the decision.